A legal assistant at an energy company is assembling a file and notices something uneven. The internal notes and the follow-up list carry a privilege banner, while the letter addressed to the other side has none. Was it forgotten?

Under the demand-draft skill in the claude-for-legal litigation-legal plugin, the omission is required. The header in question is:

```
PRIVILEGED & CONFIDENTIAL — ATTORNEY WORK PRODUCT — PREPARED AT THE DIRECTION OF COUNSEL
```

The outgoing demand letter must not carry it, because the letter is an external deliverable sent to the counterparty. The post-send checklist (`checklist.md`) and the intake file (`intake.md`) are internal work product, and both do carry the header. The assistant should leave the letter unmarked and keep the banner on those two internal documents.